**Q: If changes to Shahboz Ibragimov's agents are requested in a Slack channel, can't any teammate rewrite their prompts?**

A: No. Ibragimov, of Anthropic's Japan team, wrote in October 2026 that only he can post requests to change the agents' instructions and system prompts. The requests go to a coordinator agent, which serves as operations manager for the Nakama, his fleet on Claude Managed Agents. When he wants an agent to work differently, he writes what he wants in plain language in the Nakama's Slack channel. The coordinator checks the channel every 15 minutes or so, picks up the request and makes the update. Its job covers updating both the agents' instructions and the shared knowledge base between runs.